**Getting MTTA, MTTR and responder workload from PagerDuty**

MTTA, MTTR and incident counts can be aggregated by `day`, `week` or `month` through PagerDuty's analytics API, though only some plan tiers include it. The request filters on creation time and services and sets a time zone:

```
{"filters":{"created_at_start","created_at_end","service_ids"},"aggregate_unit":"day"|"week"|"month","time_zone"}
```

Responder workload has its own call, `POST /analytics/metrics/responders/all`. Breakdowns by service and by escalation policy are at `/analytics/metrics/incidents/services` and `/analytics/metrics/incidents/escalation_policies`. Per Anthropic's pagerduty-api skill in claude-tag-plugins, the overall aggregate comes from posting the body above to `/analytics/metrics/incidents/all`.